"Zero risk isn't the job: a CISO's guide to agentic AI" is an article written by Jason Clinton, Anthropic's Deputy CISO (chief information security officer). It shares the lessons his team learned while adopting agentic AI, along with the risk assessment framework they developed for building and deploying agents securely. Clinton describes its contents as a framework for evaluating agents for security risk, an explanation of what "bounded" risk means in practice, and a preview of where the team's work is headed.